Before approving a prototype, a product manager at a publisher asks a simple question: what does a written ad policy look like after it has been converted to rules, and how much is left over?

The Claude Cookbook guide "Content policy enforcement with Claude", published August 13, 2026, includes the committed output of a full Python notebook run, so she can read it without executing anything. In that run, Claude compiled the ad creative acceptance policy of the fictional Northwind Media Network, and the validator found no problems on the first pass:

```
round 0: clean

22 rules · 6 derived fields · 2 uncompilable
```

Derived fields are yes/no questions the model answers during extraction. Uncompilable entries are clauses that were surfaced because they couldn't become rules. These numbers describe that one sample run. The policy is made up to illustrate the pattern and must not be used as compliance guidance.